**AI Fluency for Scientists (beta): overview**

AI Fluency for Scientists is a course on Claude Academy, currently labeled beta. It is a structured program that teaches scientists how to approach their work in an AI-fluent way. The course contains 40 lessons and takes about 3 hours in total. Finishing it does not earn a completion badge.